An auction house's catalogue team tracks its Claude agent in a spreadsheet: the ID in one column, the workspace in another. The team already creates the agent with the `ant apply` CLI command (version 1.30.0 or later), so the spreadsheet repeats what the lockfile, `claude-lock.json`, records:

```json
{
  "version": 1,
  "origin": {
    "base_url": "https://api.anthropic.com",
    "organization_id": "1b0c2a4d-6c1f-4f0e-9a57-2e8d1c3b4a5f",
    "workspace_id": "wrkspc_01JwQvzr7rXLA5AGx3HKfFUJ"
  },
  "resources": {
    "./agents/summarizer.md": {
      "kind": "agent",
      "id": "agent_011CYm1BLqPXpQRk5khsSXrs",
      "version": "1",
      "hash": "d23251c8d99b3613a64f3f8d87f5fad4",
      "stamp": "1"
    }
  }
}
```

The `origin` object says where the resources live, through `base_url`, `organization_id` and `workspace_id`. Entries under `resources` are keyed by file path, and the agent's entry holds `kind`, `id`, `version`, `hash` and `stamp`. Its `id` is the value to use when starting a session. The top-level `"version": 1` is a separate field from the agent's own `"version": "1"`.